Before any hours are derived for a customer's part, an estimator has to confirm the design. In Claude for Manufacturing that checkpoint is Gate 3 of Chain 1. Repeat parts and other lines without a model go through the same gate, judged on their operation list and tolerance reading. Where a model does exist, it is an internal one built from the customer's drawing, with a geometry estimate drafted from it, and the skill that produces both is `rfq-to-quote`.